The `tres-upload-tx-header-validation` skill, from the TRES Finance plugin for Claude Code, is meant for building, fixing or validating the header row of a TRES manual transaction or sub-transaction upload CSV. It applies especially after an upload has failed with "Missing required column(s): ...". Its scope is limited to the header naming convention: it does not cover the values in the rows, and it does not cover the upload workflow.